**`displayName`, `description`, and `version` as returned by the Plugins API**

`display_name`, `description`, and `manifest_version` on a Claude Enterprise Plugins API plugin correspond to the served version's declared `displayName`, `description`, and `version`. Any of the three is `null` when nothing is declared for it. Plugins synchronized from Git have a second place to declare values: their entry in `marketplace.json`, the file listing the marketplace's plugins. That entry sets `name` and can set the other three, so the API's fields can differ from the plugin's own `plugin.json`.